**Prompt-based hooks: the four advantages claimed in plugin-dev**

Prompt-based hooks in Claude Code plugins have an LLM evaluate a written prompt, whereas command hooks run a script. The hook migration guide in the plugin-dev toolkit credits prompt-based hooks with four advantages. The first is natural language reasoning, meaning the LLM understands context and intent. The second is better edge case handling, since the hook adapts to unexpected scenarios. The third is that no bash scripting is required, which makes them simpler to write and maintain. The fourth is more flexible validation, handling complex logic without coding.